**Q: What CMake version, C++ standard and link libraries does a Zoom Video SDK bot on Linux use?**

The CMakeLists.txt template in the Zoom plugin's `video-sdk/linux` skill (Anthropic's knowledge-work-plugins repository) requires CMake 3.14 as a minimum and C++17. It finds `glib-2.0` through PkgConfig, then links `videosdk`, the GLib libraries, `pthread` and five Qt5 libraries. `BUILD_RPATH` and `INSTALL_RPATH` both point to `lib/zoom_video_sdk`, and the build output goes to `bin`. The relevant excerpts from the template follow.

```cmake
cmake_minimum_required(VERSION 3.14)
set(CMAKE_CXX_STANDARD 17)
set(CMAKE_CXX_STANDARD_REQUIRED ON)

find_package(PkgConfig REQUIRED)
pkg_check_modules(GLIB REQUIRED glib-2.0)

target_link_libraries(${PROJECT_NAME}
    videosdk
    ${GLIB_LIBRARIES}
    pthread
    Qt5Core Qt5Gui Qt5Network Qt5Qml Qt5Quick
)

set_target_properties(${PROJECT_NAME} PROPERTIES
    BUILD_RPATH "${CMAKE_SOURCE_DIR}/lib/zoom_video_sdk"
    INSTALL_RPATH "${CMAKE_SOURCE_DIR}/lib/zoom_video_sdk"
    RUNTIME_OUTPUT_DIRECTORY ${CMAKE_SOURCE_DIR}/bin
)
```